`claude remote-control` changed how it treats untrusted folders in Claude Code 2.1.284 (September 28, 2026). Before that release, running the command in a folder you had not yet trusted made it exit. The improved version asks for workspace trust on the terminal instead.

```bash
claude remote-control
```